**I'm writing the runbook for the Cyber Verification Program with EFS on Google Cloud's Agent Platform. Which step do I need to call out so nobody assumes it happens automatically?**

Call out the opt-in. To use the Cyber Verification Program with Enterprise Frontier Safeguards (EFS, in beta) on Claude Models on Google Cloud (Google managed), there are two steps, both done with the setup guide from your Anthropic account team:

1. Set up your buckets.
2. Opt the project in to EFS.

Step 2 is separate: Google's enrollment steps don't opt the project in, and your bucket setup doesn't either. Add two notes to the runbook. The program must also be on for the project, and a project doesn't need to opt in if your organization has a data retention exemption that covers the program.